**`claude --debug` for broken rule frontmatter**

Running `claude --debug` shows the parse error when the YAML frontmatter of a Claude Code rule is malformed. Frontmatter is the block between `---` markers at the top of a rule file in `.claude/rules/`, where the `paths` field scopes the rule to matching files. When that YAML doesn't parse, Claude Code ignores the frontmatter and loads the rule as if no `paths` had been set, so the intended scoping is lost.

```bash
claude --debug
```